The `env` block inside a Claude apps gateway policy's `code` or `cli` settings merges environment variables into the Claude Code CLI process. Typical uses are telemetry, auto-update control, and model-name overrides. Two update variables differ in reach: `DISABLE_UPDATES: "1"` blocks background and manual updates, which suits pinning versions through your own distribution, whereas `DISABLE_AUTOUPDATER` stops background updates.

```yaml
cli:
  env:
    DISABLE_UPDATES: "1"
```